**Q:** Should every string that goes into a tool result get its `<` and `>` escaped? My coding agent uses async tools on the Claude Messages API and reads both customer emails and source files.

**A:** Escape the emails and leave the source files alone. For third-party text, replace `<` with `&lt;` and `>` with `&gt;` before you put it in a `tool_result`. The exception is text that Claude must see exactly, such as source code that it edits. Async tools send a call's real result some time after a first result with `status: "running"`, which raises the chance that fake text looks like a tool's result. Escaping lowers that prompt injection risk but doesn't remove it. In Python:

```python
def escape_brackets(text):
    return text.replace("<", "&lt;").replace(">", "&gt;")
```